A nurse lets out a small apartment in Málaga and also wonders about insuring other parts of her life. She wants to know which of these needs she can explore in a chat with Claude today.

The ARAG Spain connector for Claude covers the apartment. At launch, it supports ARAG Home Rental, an insurance product designed for landlords of residential properties in Spain. She fits that description: she is a landlord, the property is a home, and it is in Spain.

Her other insurance questions fall outside what the connector supports at launch. Its Claude marketplace listing says that additional ARAG products may be added in future phases. The wording is "may," so it describes a possibility and not a commitment. For now she can use the connector to learn about ARAG Home Rental.